**Q: How do I get back into my last Remote Control session in Claude Code, and how can I tell which sessions are disconnected?**

Use the command that Claude Code 2.1.229 documented for resuming the most recent Remote Control session:

```bash
claude remote-control --continue
```

For the second part, look at the labels from `ListAgents`. Version 2.1.229 made it mark disconnected Remote Control sessions as `offline`. It also began labeling your cloud sessions as `cloud`, so both kinds can be recognized in the listing.